**Calling Get artifact metadata with curl**

Get artifact metadata, a Claude API compliance endpoint, can be called from the command line with curl. The artifact version ID goes at the end of the URL, the `anthropic-version` header is set to `2026-10-21`, and a compliance API key is sent as a Bearer token in the `Authorization` header:

```bash
curl https://api.anthropic.com/v1/compliance/apps/artifacts/$ARTIFACT_VERSION_ID \
    -H 'anthropic-version: 2026-10-21' \
    -H "Authorization: Bearer $ANTHROPIC_COMPLIANCE_API_KEY"
```